**Our OAuth authorization server is only reachable internally. Do the normal steps for adding a connector still apply to an MCP server behind a Claude Enterprise tunnel?**

That depends on how the authorization server is exposed. The same check applies when it sits inside your network and when its source-IP allowlist blocks Anthropic. Work out your case before anyone adds the connector:

* **The tunnel has no route for the authorization server:** follow the OAuth sign-in setup procedure in place of the standard steps.
* **It has a route, but you haven't published split metadata:** set the Tunnel OAuth configuration in place of the standard steps, which leave that option off.

With both a route and split metadata, the standard steps apply after you confirm that `authorization_servers` in the MCP server's `/.well-known/oauth-protected-resource` lists the route's hostname.